**I'm adding columns to our warehouse for the merged chat-plus-Cowork experience. Where does the Claude Enterprise Analytics API put those numbers?**

The location depends on the kind of endpoint. Chat and Cowork unified, the feature that brings Cowork's features into claude.ai chat, shows up in two shapes.

In user activity and in skill, connector, and plugin usage, look for one object:

```
chat_cowork_unified_metrics
```

Activity summaries, which hold organization-level active user figures, use three counters instead:

```
chat_cowork_unified_daily_active_user_count
chat_cowork_unified_weekly_active_user_count
chat_cowork_unified_monthly_active_user_count
```

Let these columns tolerate absence. On deployments that don't offer Chat and Cowork unified, its fields are left out of the response.